**Q: I'm building an assistant that turns Zoom meeting transcripts into action items. Has Zoom published anything close to that?**

The closest match is `zoom_rtms_langchain_sample`, which uses LangChain with transcripts to produce action items. It appears in the list of official Zoom repositories that ships with the partner-built Zoom plugin in Anthropic's knowledge-work-plugins repository, in the group for RTMS (Zoom's Real-Time Media Streams). Two more samples in that list are meeting assistants. `rtms-meeting-assistant-starter-kit` is a meeting assistant starter kit in the same RTMS group. `arlo-meeting-assistant` is described as an RTMS-powered meeting assistant, but the list places it under the Zoom Apps SDK, so it is easy to miss when scanning only the RTMS table.